**Paused before any block was finished**

Sometimes a batch request pauses so early that not one content block is complete. In that case the developer sends the resumption token in a new Message Batch and appends no message for Claude's output. In every other case the prior output has to travel with the token: gather the `content` blocks (`Content` in C# and Go) from all the turn's responses into a single closing `assistant` message. Either way streaming stays off, since batches don't support it. These rules define a resuming batch request in the Claude API's Resumable Messages beta.